**Q: What's the reasoning behind Anthropic's commitment to cyberdefense? Who does it think is responsible?**

Anthropic's stated view is that frontier AI capabilities are advancing faster than any single team can respond to. It pairs that with the claim that many groups share the work. Its cybersecurity solutions page names five that "all have a role to play": developers, vendors, researchers, open-source maintainers, and public-sector defenders. That view introduces the commitments Anthropic describes for itself, which cover supporting open-source security, defending mission-critical systems, and advocating for policy that backs defenders.